**I'm new to this and mostly want to look at who's leaving and how groups of customers behave. Which tools in the ChartMogul plugin for Claude should I know by name?**

The ChartMogul plugin in the Claude marketplace lists six tools on churn (subscribers leaving), cohorts (groups of customers) and subscribers. For churn, the names are `churn_summary` and `churned_subscribers`. Cohorts are covered by `cohorts` and `cohorts_summary`. The remaining pair, on customers and subscribers, is `customer_count` and `free_and_paid_subscriber_movements`. You will also see two reference tools in the same list, `cfl_reference` and `cfl_reference_for_plan_filters`. According to the listing, ChartMogul's MCP server lets you analyze churn, retention and cohorts using natural language.